**The key file is ready; where does it go?**

Oksana handles IT for a regional museum network. A colleague in charge of Google Cloud created a service account and gave her a JSON key file so that curators can ask Claude about visitor numbers stored in BigQuery. She is unsure whether to copy one field out of the file or all of it.

The file belongs in the BigQuery connector of Claude Tag, which answers `@Claude` mentions in channels. Oksana goes to **Organization settings > Claude Tag > Claude's connectors**, clicks **Add**, and selects **BigQuery**. In the connect form she pastes the whole JSON key file from Google Cloud Console into **Claude's service account key (JSON)**, then clicks **Connect** to save. If this is the first BigQuery credential added from that tab, it is on in every workspace and channel as soon as it is saved.